**Q: Computer use can drive any UI, so why not use it for everything, even apps that have an API?**

Cost is one reason. With computer use through the Messages API, every screenshot stays in the conversation, so each step costs more than the one before. When the software offers a direct interface, use that instead. A direct interface can be an API, a command line or an MCP server, which is a service that offers its functions to Claude as tools. Computer use is for software that has none of these, such as an old desktop app that gives you only windows and buttons.